Because the two policies being compared are read the same way, NVIDIA OpenShell's extension of binary rules to child processes leaves one guarantee intact, according to ISSUES.md in Anthropic's claude-quickstarts openshell-policy project. The extension matters to rule authors, since a listed shell or interpreter covers whatever it starts. It makes no difference to the check that a policy allows nothing its boundary policy does not, which the project calls a containment proof.